# Questions and answers: local reasoning, global reasoning and model choice at Cursor

These answers report the views of Nate Schmidt, the engineer who works on evals and model behavior at Cursor, as given in an Anthropic customer story dated July 17, 2026.

**What does Schmidt mean by local and global reasoning?**
He used the terms to explain a personal test in which a model is told to build a rocket and land it on the moon in a space-flight simulator. Claude Opus (no version number is given) showed "local reasoning," attending to what had just happened and what was immediately about to happen. Claude Fable 5 showed "global reasoning," which he describes as thinking about the entire mission.

**When does he choose Claude Fable 5 over cheaper, less intelligent models?**
His test is whether the destination is known. Someone with a good sense of the path from A to B might not need Fable, while someone standing at A with no idea where B is will find it an excellent choice. He adds: "When I want to build something the right way, Fable is the first model I think of."

**Does his team use Claude Fable 5 for everything?**
It does not. Faster, lighter models handle routine work, and Claude Fable 5 comes in for problems where capability is the constraint. Schmidt calls this combination, chosen to balance cost and performance, the most effective setup the team has run.

**What does he optimize for on the hardest problems?**
On "the p99 of problems," his target is time to solution. "And I think Fable is the best model for solving our hardest problems," he says.